# Code review: a hand-written `.mobileconfig` for Claude Desktop on 3P

An administrator submitted this fragment of a macOS profile for Claude Desktop on third-party (3P):

```xml
<key>inferenceProvider</key>
<string>gateway</string>
<key>inferenceModels</key>
<string>claude-sonnet-5, claude-opus-5</string>
<key>inferenceGatewayOidc.clientId</key>
<string>desktop-client</string>
```

**`inferenceProvider`: approved.** Strings and enums go in as plain text, and an enum must be one of the values listed for that key in the configuration reference. The other scalars can be strings too: `"true"` or `"false"` (or `1` / `0`) for a boolean, and decimals such as `"3600"` or `"0.85"` for integers and numbers.

**`inferenceModels`: change requested.** A comma-separated list is not JSON. Array-typed keys take a JSON array encoded as a string:

```xml
<key>inferenceModels</key>
<string>["claude-sonnet-5","claude-opus-5"]</string>
```

Other structured types follow the same rule: enum arrays like `["userPrompts","toolDetails"]`, name-to-value objects like `{"X-Org-Id":"team1"}`, objects with listed fields like `inferenceIdpOidc`, and arrays of objects like `managedMcpServers`.

**`inferenceGatewayOidc.clientId`: remove.** The app never reads dotted key names. `inferenceGatewayOidc` is one key whose value is an entire JSON document, and so are `inferenceModels`, `managedMcpServers`, `allowedEgressHosts`, and `otlpHeaders`. Write a single `inferenceGatewayOidc` key holding the complete object, with the fields its reference entry lists.

**Optional: native plist containers.** A macOS profile can carry these values as `<array>` or `<dict>`, and the app interprets them as the equivalent JSON. If the same settings will go to Windows, keep the JSON string: it is the encoding that works on every platform, appearing as one `<string>` element containing `[...]` or `{...}` here and as a `REG_SZ` value in the registry.